Financial analysis, default risk metrics and qualitative insights are three offerings that one Claude marketplace listing groups together for people who assess risk. It presents them as coming from a unified layer that stretches across the core credit data categories commonly used in risk assessment. The product that provides this layer, by the listing's account, is Moody's Credit MCP.